**Briefing in questions: Compliance API coverage for Claude Cowork and Claude Code**

*What did Anthropic announce?*
On August 11, 2026, Anthropic said that Claude's Compliance API now covered Cowork across the desktop app, web and mobile, along with Claude Code in the CLI and desktop app. The coverage began as a beta for Claude Enterprise customers.

*Why did Anthropic say it mattered?*
By Anthropic's account, security and compliance teams depend on the Compliance API for a view of Claude use across their organization, for audits and eDiscovery, without setting up logging infrastructure surface by surface. Adding Cowork and Claude Code closed a gap, the company said, because those sessions now appear next to Claude chats.

*What does a team receive for each session?*
A session record, which combines content with metadata. The content is made up of prompts and responses, tool calls content (web and MCP), and skills and artifacts content captured as transcript text. The metadata gives the verified user ID and email address, the organization ID, session and per-message IDs, and timestamps.

*Does existing Compliance API data change?*
No. The new session endpoints are additive, and nothing changes about the data an organization already pulls. Teams retrieve Cowork and Claude Code content and metadata through the Compliance API interface that they already use for Claude chats.

*Must an OpenTelemetry export be switched off?*
No. Organizations already exporting OpenTelemetry data can leave that export running. The Compliance API can operate alongside it, with no infrastructure required from the organization.